Marcus administers a platform where several teams share Claude, and he is asked three things about yesterday's traffic: which tier handled each call, whether the faster mode was used, and how many server tool requests were made. He had planned to reconstruct this from each team's configuration.

A beta Messages API response (`POST /v1/messages`) reports all three in its `usage` object:

- `service_tier` says whether the request used the `"standard"`, `"priority"` or `"batch"` tier.
- `speed` gives the inference speed mode used, `"standard"` or `"fast"`.
- `server_tool_use` reports the number of server tool requests.

Each of the three can be null, so his log schema has to allow empty values. The value `"standard"` occurs in both `service_tier` and `speed` with different meanings, so Marcus stores them in separate, labeled columns.